The gotchas.md file of the job-post-builder skill, in Anthropic's small-business plugin, gives Claude a rule for the moment it opens DocuSign. Right after navigating to `https://app.docusign.com`, Claude is told to look for a login screen instead of immediately trying to upload the offer letter. When a login prompt is showing, the instruction is to pause, ask the user to log in, and wait for the user's confirmation before going any further.